"Calls: blank" appeared down an entire column of the internal dashboard for a greeting-card generator. The developer had just changed the query so that spending on web search showed separately from spending on tokens.

This is expected behavior in the Usage and Cost Analytics API (beta). Each row from `GET /v1/organizations/analytics/cost` has a `cost` object with a `requests` field, but once the request specifies `group_by[]=cost_type` or `group_by[]=token_type`, `requests` is `null` on every row. Either dimension alone triggers it.

To fill the column, make a second query over the same range without those two dimensions. The usage endpoint, `GET /v1/organizations/analytics/usage`, also reports request counts and shares the cost endpoint's filters, time buckets, and other dimensions. In the Python SDK that count is `row.usage.requests` on results from `client.beta.organization.analytics.usage.list()`.